Resumable Messages (Claude Messages API, beta header `resumption-2026-10-08`) does not return a resumption token at every stop. A response can end with a `stop_reason` of `max_tokens`, `server_timeout` or `pause_turn` while `stop_details.resumption` has a type other than `available`, such as `unavailable`. A turn in that state can still be continued. Anthropic's troubleshooting guidance for Resumable Messages explains how to continue a turn that has no token, and it also explains how to fix a request that fails.